**Why the overnight job didn't run on a sleeping laptop**

Tomás, a bookkeeper, set Claude to go through his ledger notes at 2:00 AM, but nothing happened at that hour. His laptop had dozed off.

Scheduled tasks, the prompts saved with a schedule in Claude Desktop on third-party (3P), run locally on the user's device. The device must be awake with the app open. Two toggles in **Settings > Desktop app** help:

* **Keep computer awake**: the device doesn't sleep when idle while Claude Desktop is open. Closing a laptop's lid still puts it to sleep, so Tomás leaves the lid up.
* **Run on startup**: the app opens when he logs in to the device.

One kind of deployment is the exception. If it runs every session on a server and none on the device, that server keeps and runs the tasks.